**`injection_location` on a self-hosted server**

`injection_location` is a field of an environment variable credential, the kind of Claude Managed Agents credential whose real value the egress gateway puts into requests while the sandbox holds a placeholder. Java and PHP call it `injectionLocation`, and C# and Go call it `InjectionLocation`. A self-hosted Claude Managed Agents server requires the field and accepts one value, shown here in JSON:

```json
{"header": true}
```

Leaving it out or sending something else produces a `400` error that names the field.